Mid-conversation system messages, which add system instructions partway through a Claude conversation, are available on select models only. The feature is eligible for zero data retention, with restrictions applying to Covered Models, and it is eligible for HIPAA readiness. In the Messages API it is a request-shape capability of `/v1/messages`: the `role: "system"` messages flow through the standard inference path, and nothing is stored server-side after the response.